# Troubleshooting managed remote connectors in Claude Desktop on 3P

Each problem below concerns a remote server entry in `managedMcpServers`, the list of MCP servers that administrators configure for Claude Desktop on 3P.

**The timeout I set has no effect.**
`toolTimeoutSec` caps how many seconds Claude waits for a single tool call to that server, and for those calls it stands in for `mcpToolTimeoutSec`. Only whole numbers from 5 to 3600 are accepted. A value such as `2`, `90.5` or `7200` is ignored. With the field left empty, the MCP tool call timeout applies.

**A long call is cut off although the server reports progress.**
Progress messages do not extend the limit. Raise `toolTimeoutSec` to cover the whole duration of the call.

**Calls time out while users are signing in.**
Time spent on a sign-in or consent step during a call is counted against `toolTimeoutSec`. Give any server that asks for sign-in a generous value.

**A connector went off for most people after an edit.**
Look for `"defaultState": "off"`. Adding it to a connector already in use switches the connector off for every user who has not turned it on personally, and scheduled tasks are affected too. Users can turn it back on themselves.

**A plugin's server ignores `defaultState`.**
That is expected. The setting does not apply to a plugin's server that matches the entry.

**The icon value is too long, or the Windows policy value is filling up.**
`icon` takes a PNG or JPEG image encoded as a base64 `data:` URI, with a ceiling of 4,096 characters. A PNG no larger than 48 by 48 pixels works well. Windows Group Policy stores the entire `managedMcpServers` list in a single value limited to 65,535 characters, so every icon uses part of that shared space.